**`--append-system-prompt` versus `--system-prompt` in Claude Code Action**

`--append-system-prompt` and `--system-prompt` are two flags that can be passed through the `claude_args` input of Claude Code Action (`anthropics/claude-code-action`), and they differ in effect. The first appends its text to the default system prompt, which matches how the v0 input `custom_instructions` behaved. The second replaces the default system prompt entirely.

```yaml
claude_args: |
  --append-system-prompt "Focus on security"
```